**The skill runs on command but is never picked**

Henrik's Claude Code plugin has a skill that drafts release notes. Typing its `/<plugin>:<skill>` command works every time. Asking in plain words, "write up the notes for this release," never brings the skill in, so he has been telling colleagues to memorize the command.

For this symptom, there are three causes to check, in this order:

1. **The skill sets `disable-model-invocation: true`.** That line keeps Claude from invoking the skill on its own, so remove it from a skill Claude should pick by itself.
2. **The description doesn't match how people ask.** Compare its wording with the requests colleagues really type.
3. **The description is truncated.** With many skills installed, Claude Code shortens descriptions to fit the listing's character budget, which can strip the keywords Claude needs to match a request.

Henrik starts with the first item.